Late in the afternoon, Devon types a request into Claude asking it to open the tax evaluator for a client. He isn't sure whether that can happen in the chat at all or whether it lives on BlackRock's website.

In the BlackRock Advisor Center plugin, the skill for this case is `ac360-capability-router`. It routes Advisor Center workflow requests of two kinds: those that belong in the web experience, and those that no other loaded skill or direct tool can complete. Being asked to open the tax evaluator is one of its stated triggers, and being asked to run a tax analysis is another. Devon's request matches the first of these, so this is the skill meant to handle it and route it.